"Guest Lecture Series: Leadership in Engineering" is a webinar series listed among the resources on claude.com. Its subject is summed up in one line: "Lessons on leading engineering teams, roadmap decisions, and career paths in the AI era." Three topics therefore frame the series: how to lead a team of engineers, how to decide what goes on a roadmap, and how careers develop now that AI is part of the work.